**Remote Control picks and "is not a recognized model id"**

For a model picked from a device connected through Remote Control, Claude Code checks the string locally. It raises the "is not a recognized model id" error unless the string is a model alias, a model that Claude Code lists or you configured, or an ID that starts with `claude-`. A mistyped ID such as `claud-sonnet-5` fails this test. Before v2.1.260 the check didn't cover Remote Control picks, so Claude Code applied an unrecognized string and the next request failed.